**Occasional use and daily use of Claude Code: how one Anthropic webinar draws the line**

Anthropic's on-demand webinar "Claude Code Advanced Patterns: Subagents, MCP, and Scaling to Real Codebases" is organized around a contrast between two kinds of team. One uses Claude Code now and then. The other has made it part of how it ships every day. The webinar's subject is the set of patterns that separates them.

**The starting point.** The intended viewer has already completed first tasks with Claude Code. Supplying context, reviewing what Claude Code produces, and landing a commit are taken as known, and the session picks up from there.

**Beyond it: the size of the codebase.** Anthropic describes the codebases in question as "large, messy, real-world" ones, and the webinar covers context strategies that keep Claude Code effective in them. It lists three:

- structuring the CLAUDE.md file for monorepos, which are single repositories that hold many projects;
- managing context windows when the code runs to hundreds of thousands of lines;
- keeping Claude focused on the task at hand.

**Beyond it: the place where Claude Code runs.** The webinar also reports where teams are putting Claude Code in their CI (continuous integration) pipelines. The uses it names are automated review of PRs (pull requests), test generation, and patterns that catch regressions before a human sees them. A regression here has its usual meaning of a change that breaks something that previously worked.